**"Maintenance" is a vague name for an IAM role. Can someone spell out what Anthropic does with it in an EFS bucket on S3?**

In customer-owned storage for Enterprise Frontier Safeguards (EFS, in beta) on Amazon S3, the role ending in `maintenance` lets Anthropic do the following:

- Read and write objects under `slab/`, `media/` and `slab-manifest/`, and add delete markers to them.
- Read the inventory reports under `inventory/` and the bucket's configuration.
- List `slab/`, `media/`, `slab-manifest/` and `inventory/`.
- List unfinished multipart uploads anywhere in the bucket.

On the bucket's KMS key, it holds `kms:GenerateDataKey` and `kms:Decrypt`. One limit matters most: its deleting stops at delete markers, and it never removes an object version.